**A colleague told me that `DELETE /phone/numbers` in the Zoom Phone API is for unassigned numbers. Is she right?**

She is. The Zoom Phone API summarizes `DELETE /phone/numbers` as "Delete unassigned phone numbers", and its operation ID is `deleteUnassignedPhoneNumbers`. A second operation also deals with unassigned numbers: `PATCH /phone/numbers/sites/{siteId}` updates a site's unassigned phone numbers (`updateSiteForUnassignedPhoneNumbers`), with the site named by `{siteId}` in the path.

```
DELETE https://api.zoom.us/v2/phone/numbers
PATCH  https://api.zoom.us/v2/phone/numbers/sites/{siteId}
```

Both operations are listed under the Phone Numbers tag in `skills/rest-api/references/phone.md`, the Phone endpoint inventory of the Zoom plugin in Anthropic's knowledge-work-plugins repository.